The head of customer support at a travel company keeps receiving requests to add AI to one more screen, often because a competitor just announced something similar. He suspects that many of these additions would not help his staff or his customers, and he wants an outside argument to bring to the next planning meeting.

That argument is one of the topics in "How Anthropic and Asana transform work at scale with AI agents," an on-demand webinar on claude.com featuring Tony Chang of Asana and Janak Sevak of Anthropic. Under the heading "Core value over feature chasing," the webinar explains why focusing on core use case value beats "AI for AI's sake." For the support lead, the speakers' position favors judging each request by its value to a core use case. He can watch the webinar for their reasoning.